A container that serves one Claude Managed Agents session on a self-hosted environment should hold only that session's credential, the work item's `secret` injected as `ANTHROPIC_WORK_SECRET`. That secret is enough for the worker inside, provided it is `ant` CLI 1.32.0, Python SDK 1.5.0, TypeScript SDK 0.125.0 or Go SDK 1.72.0, or a newer release. A credential reaching all sessions in the environment has to stay out of the container's variables, and that credential is `ANTHROPIC_ENVIRONMENT_KEY`.